Every workspace, not only the first, brings one more step for certain organizations on Claude Models on Google Cloud (Anthropic managed). They are the ones with existing access to the beta Enterprise Frontier Safeguards (EFS) plus two arrangements: a Business Associate Agreement (BAA) with Anthropic and Legacy Zero Data Retention (ZDR). Whenever such an organization enables EFS for a workspace, the Claude Console presents a mandatory checkbox concerning protected health information.